**Q: We keep changing models and forgetting to update the agent's docs. How does Anthropic's data team stop that from happening?**

Anthropic's data team put its skill markdown files (the docs its Claude analytics agent reads on demand) in the same repo as its transformation models. The pull request that changes a model is then the same one that updates the doc describing it. A code-review hook backs this up by flagging any reporting-model change that doesn't touch a skill file. As of the team's June 3, 2026 article, roughly 90% of its data-model PRs included a skill change in the same diff. Maintenance also meant removing material: the team regularly pruned skill scaffolding as models improved and earlier failure modes no longer applied.